**Q: Is there a conversation object in the Anthropic Go SDK that tracks turns for me? I couldn't find where to attach a follow-up.**

The history is a slice that your own code maintains. Keep a `[]anthropic.MessageParam`, grow it after every exchange, and pass the whole slice as `Messages` on each `client.Messages.New` call.

After a response named `message` comes back, append two entries: Claude's reply, converted with `message.ToParam()`, and then the user's next turn.

```go
messages = append(messages, message.ToParam())
messages = append(messages, anthropic.NewUserMessage(
	anthropic.NewTextBlock("My full name is John Doe"),
))

message, err = client.Messages.New(context.TODO(), anthropic.MessageNewParams{
	Model:     anthropic.ModelClaudeOpus5_6,
	Messages:  messages,
	MaxTokens: 1024,
})
```

Repeat the same pair of appends for each later turn.